Priya leads quality assurance for an online language school. She is deciding whether a drawer of phones and tablets, checked after every design change, would end the display complaints.

Anthropic's article "Build responsive web layouts", dated October 10, 2025, gives a mixed answer. It notes that many teams maintain collections of actual devices to check how layouts render across iOS Safari, Android Chrome and various screen densities. It says this device testing catches many real-world rendering issues, but that the process is time-consuming. Testing every layout change across six or eight devices adds friction to the development cycle. The article adds that this testing still can't catch every edge case across the hundreds of device and browser combinations that users actually have. By that account, Priya's drawer would find many problems at a cost in time, and some would still get through.